**How a server can become reachable before Claude Science is set up**

An Owner who never configured Claude Science might assume Claude can't use members' servers, yet it can. If the Team or Enterprise organization has **Chat and Cowork unified** or uses Cowork in the cloud, any SSH connection a member adds from the Claude desktop app's **Code** tab can be handed to Claude for chats and tasks. The reason is the default: SSH starts out on everywhere except HIPAA organizations.